**I have the JWT from our identity provider. Where does it go in a Claude Platform OAuth request, and what must sit next to it?**

It goes in the `POST` body as `client_assertion`, with two companions. A JSON body's authentication fields look like this:

```json
{
  "client_id": "YOUR_CLIENT_ID",
  "client_assertion_type": "urn:ietf:params:oauth:client-assertion-type:jwt-bearer",
  "client_assertion": "JWT_FROM_YOUR_IDENTITY_PROVIDER"
}
```

Send all three on every `POST` to the pushed authorization request (PAR), token and revocation endpoints on `auth.claude.com`, alongside that request's own parameters. The `client_assertion_type` value is a fixed string. `client_id` is your OAuth app's client ID, and it is still required even though the assertion is present. Claude Platform OAuth is in beta, so parameters can change.